Current versions of the code execution tool, `code_execution_20250825` and later, are backward compatible with the legacy `code_execution_20250522`. The tool is Claude's sandbox for running code through the Claude API. All existing Python code execution continues to work exactly as it did, and a Python-only workflow requires no changes. One caution applies to applications that parse responses programmatically: `code_execution_result` is replaced by `bash_code_execution_result` and `text_editor_code_execution_*_result`, so that parsing logic should be reviewed.